**Q: I'm writing error handling for our job that syncs the ZDR eligibility list from the Claude API. What do the status codes mean?**

Fetching the zero data retention (ZDR) eligibility list involves two beta requests (`platform-efs-attestation-2026-11-05`): one finds the newest version, the other downloads its file. Handle these cases:

- **429 on download:** Your organization gets up to five downloads a minute. Past that limit, pause for 60 seconds.
- **404 on download:** Look up the newest version again and download with its ID.
- **403 on either request:** The credential doesn't have the required role, which is the developer role or higher.
- **503 on either request:** Retry the request.

Each version needs to be downloaded only once, so design the job to fetch the file per version and not per end customer.